Agent loops often add a reminder meant for a single turn and strip it from the following request. On the Claude API that deletion rewrites earlier history, so the prefix no longer matches the prompt cache. Keep the reminder in the transcript and scope it to its turn: send it as a system message carrying `clear_at: "next_user_message"`, with the beta header `mid-conversation-system-clear-at-2026-08-21`. It runs wherever mid-conversation system messages do, namely Claude Haiku 5.5, Sonnet 5.6 and 5.5, Opus 5.6, 5.5, 5 and 4.8, and Fable and Mythos 5 through 5.2.